**Q: Is there anything the Zoom Meeting SDK for Web can't do no matter which browser my users pick?**

A: Yes, two things. The browser-support reference in the Zoom plugin for Claude (`partner-built/zoom-plugin` in the anthropics/knowledge-work-plugins repository) lists two limitations that apply to all browsers. First, end-to-end encryption (E2EE) is not supported on any web browser, although the feature matrix does show TLS 1.2 + AES-GCM encryption as available everywhere. Second, a participant joining from the web cannot be remote-controlled, because browsers don't support this. Giving remote control is a separate feature, which the matrix marks as supported on Chrome, Firefox, Safari and Edge. Switching browsers will not remove either of the two limitations.